Three or four detailed bullets, each marked with ■ and built from a bold header and 3-5 sentences, carry the text on the opening page of an equity research initiation report. Around them sit a rating box with all its elements, the stock price chart labeled Figure 1, and a financial summary table whose years read "A" (actual) or "E" (estimate). The title states the thesis and avoids generic wording, and the header reads "INITIATING COVERAGE". This is the Page 1 format that the initiating-coverage skill's Task 5, in anthropics/financial-services, sets for Claude.